**Does naming my tool "bash" turn on Claude's built-in shell tool?**

*I wrote a tool with `"name": "bash"`, a description and my own `input_schema`. As far as I know, the Claude API recognizes the name and treats it as the official one. Correct?*

That belief is mistaken. A custom tool that happens to be called `"bash"` is an ordinary user-defined tool, and it gets none of the built-in behavior of the bash tool that Anthropic defines. The name alone does not select the built-in version.

To get the Anthropic-defined tool, replace your definition with the declaration that carries its `type`, and drop your schema, since the input schema is already built into the model:

```json
{"type": "bash_20250124", "name": "bash"}
```